**Three metrics over five periods in a client review**

To show a client how their money has done, returns can be set out over quarter to date (QTD), year to date (YTD), 1-year, 3-year and since-inception periods, with portfolio return, benchmark return and alpha reported for each. One skill in Anthropic's anthropics/financial-services GitHub repository asks Claude for this table at two levels, the individual account and the household in aggregate. It is the Portfolio Performance step of `client-review`, in the meeting-prep-agent plugin.